**Q: Must we use an Anthropic tool to compare our customers with the ZDR eligibility list, or can we build our own?**

Either works: your own tools or the matching script from your Anthropic account team. The comparison runs on your systems, and you don't send Anthropic your end customers' names for this check.

The zero data retention (ZDR) eligibility list is a CSV with a header row and two columns, `legal_name` and `domains`. Semicolons separate a company's domains, and some companies have none. Compare each end customer's legal name and primary domain with those columns, ignoring personal email domains such as `gmail.com`. For every end customer, record the list version's ID, the date and the result.